The founder of a small podcast research service is drafting a cost spreadsheet. Their assistant gathers background on guests from the internet, and a newer setup has Claude run code to discard irrelevant results. The founder adds a row for the cost of running that code and cannot find a number for it.

That row can be removed. The setup is dynamic filtering, part of the Claude web search tool in versions `web_search_20260209` and later, available with Claude 4.6 and later models and Claude Mythos Preview. It runs web search from inside code execution that the API provisions automatically. Code execution calls made this way carry no additional charges beyond the standard token costs.

The statement covers the code execution calls that dynamic filtering makes. Filtering also affects the token row, because keeping irrelevant results out of the context window reduces token use on search-heavy requests.